A warehouse restocking assistant raises its "spending limit reached" notice by watching the overall job alone. One evening two helpers paused for lack of budget while a third was waiting for an action on a supplier order, and the developer could not tell which condition came first for the job as a whole.

Claude Managed Agents (beta) sets an order for this case. A multiagent session's budget is one cap shared by all threads, the isolated event streams in which its agents run. Threads pause independently at the cap with `stop_reason: budget_reached`. At the session level, however, a thread waiting on `requires_action` outranks the cap.

Session-level signals alone are therefore a poor detector of the cap while such a thread is waiting. The assistant should also inspect `stop_reason` on each `session.thread_status_idle` event, which shows per thread which helpers paused at the shared budget.